**Q: I assume the Vm Disk Cleanup plugin only wipes temp files and leaves things like node_modules alone. Is that right?**

No, its stated scope is wider than temp files, and node_modules is named explicitly. The Claude marketplace listing for Vm Disk Cleanup says that the plugin clears four kinds of things:

- caches
- temp files
- build artifacts
- node_modules

The listing also says that this happens in a phased cleanup, meaning the clearing is done in stages. The purpose, by the listing's description, is to prevent and recover from disk-full errors in Cowork session VMs and Claude Code environments. Anyone who expects node_modules or build artifacts to be left alone should know that both are among the items the plugin is described as clearing.